**Q: Embeddings capture the meaning of the text, so once I've embedded my chunks I can throw the originals away, right?**

No. In a RAG (retrieval-augmented generation) system, you must be able to retrieve the original text along with each stored embedding. An embedding is just an array of numbers with no direct meaning to humans. When a search returns the most similar embeddings, you need the actual text for two purposes: understanding what was found and using it to generate a response.

The Claude Academy course "Claude with Google Cloud's Vertex AI" handles this in Python by saving each chunk next to its vector in `store`, an instance of its custom `VectorIndex` class:

```python
store.add_vector(embedding, {"content": chunk})
```

Some implementations store an ID that points back to the text instead.